An enterprise that wants to know which of its data is sensitive, where that data is stored and which people can reach it needs the data found and classified first. That is the job of the AI security platform built by Cyera. Anthropic's customer story about Cyera describes the platform in those terms before turning to how Cyera's own staff use Claude.